Checking a Claude Managed Agents memory store (a workspace-scoped container for agent memories) from a shell takes an Anthropic API key and the store's ID. The command below puts the ID at the end of the URL, authenticates with `Authorization: Bearer`, and adds version and beta headers.

```bash
curl https://api.anthropic.com/v1/memory_stores/$MEMORY_STORE_ID \
    -H 'anthropic-version: 2026-10-21' \
    -H 'anthropic-beta: agent-memory-2026-07-22' \
    -H "Authorization: Bearer $ANTHROPIC_API_KEY"
```

That curl call invokes the Claude API's beta Retrieve a Memory Store operation.